Will a Claude Tag Bundle remain editable through the Claude Tag API after someone attaches it to a group direct message? It will, and the same holds when it's attached to a channel, a workspace, or the Slack defaults found on Claude Tag's **Slack** page in claude.ai. Matching channels by name doesn't get in the way of API changes either; that name-based way of applying a Bundle is called a channel rule. The API is in beta for Claude Enterprise organizations only.